Cross-reactivity of a designed binder is unwelcome for some proteins and usually welcome for others. Against the target's closest human paralogs, same-family domains and 1–2 unrelated decoys of the same fold, co-folding should give low confidence. Against mouse and cynomolgus orthologs, binding is usually desired because of animal models. Co-folding confidence separates on-target from off-target only roughly, and that limit has to be stated with the results. When sequences are available or can be staged, this panel is run on each design as check A6 of binder-gauntlet, a skill in Anthropic's anthropics/life-sciences repository.